A developer at a travel startup prints the links that his Python agent finds while searching the web. His loop crashes now and then, because it treats every result as a dict and some results turn out to be plain text.

That mix is the defined output shape of the built-in `WebSearch` tool in the Claude Agent SDK for Python. The output dict has `query`, `results`, and `durationSeconds`, a float giving the search duration in seconds. Each item in `results` is either a string or a dict with a `tool_use_id` and a `content` list, and every entry in that list has a `title` and a `url`.

With the tool's output dict in `output`, a type check fixes the loop:

```python
for item in output["results"]:
    if isinstance(item, str):
        print(item)
    else:
        for link in item["content"]:
            print(link["title"], link["url"])
```